An ethics committee member reading a draft protocol wants to know what happens when a participant has a severe side effect that no table row mentions. The clinical-trial-protocol skill in Anthropic's anthropics/healthcare repository has Claude add general toxicity management guidelines to Section 6.2 when dose modifications are required. The intervention is held for any Grade 4 toxicity, apart from specific exceptions such as lab abnormalities without clinical sequelae. It is also held for Grade 3 toxicity that is symptomatic or clinically significant, for specified organ toxicities at lower grades, and when supportive care cannot manage the toxicity. The standard hold lasts until the toxicity resolves to Grade ≤1 or baseline. The protocol specifies a maximum hold (example: "Maximum 4 weeks"), and toxicity unresolved within it means permanent discontinuation. The protocol is preliminary and does not constitute IRB approval.